**Design note: two Claude organizations, one Microsoft Entra tenant**

Suppose a company runs two Claude Enterprise organizations, A and B, and both connect the same Entra tenant for sensitivity label blocking. This beta feature keeps Claude from working with content that has selected Microsoft Purview sensitivity labels.

**The connector combines the lists.** Anthropic's Microsoft 365 connector blocks any label that A or B chose. It does so for everyone who uses the connector with a work or school account from the tenant, even people outside the Claude organization that chose the label.

**The add-ins follow the Claude account.** In Claude for Excel, PowerPoint, Word, and Outlook, an organization's labels are blocked for members signed in to the add-in with an account in that organization. An add-in that uses Amazon Bedrock, a gateway, or another third-party platform has its own settings.

**The label allowance is shared.** The cap is 48 blocked labels in each tenant, counted across every connected Claude organization, so A and B should plan their lists together.

**Sublabels have to be picked one by one.** A blocked parent label doesn't carry its sublabels with it, and a sublabel created later stays unblocked until someone selects it.

**Labels from other tenants don't match.** A document labeled in a partner's Entra tenant has the partner's labels, so neither list catches it.

Each organization edits its list under "Blocked sensitivity labels," using "Add labels" to add and the same page to remove. A newly created label can take time to show up, and signing in to Microsoft again refreshes the choices.